**Q: I'm building a research writer in Claude Managed Agents that Outcomes will grade. Which tools does it get, and where does its document go?**

In the Claude Cookbook Outcomes guide (May 3, 2026), the writer agent gets four tools from the `agent_toolset_20260401` toolset, passed to `client.beta.agents.create` in the Python SDK under the Managed Agents beta:

```python
tools=[
    {
        "type": "agent_toolset_20260401",
        "configs": [
            {"name": "web_search"},
            {"name": "web_fetch"},
            {"name": "read"},
            {"name": "write"},
        ],
    }
],
```

The writer's system prompt tells it to save the deliverable to `/mnt/session/outputs/brief.md`. The grader, the second agent that Outcomes runs to check the work against your rubric, receives the same tools as the writer, and the guide's rubric points it to that same file path.